**Troubleshooting: a client waits forever for a workflow run to finish**

*Symptom.* A Claude Managed Agents (beta) session starts a dynamic workflow run, the work visibly ends, and the client's wait loop never exits or exits too early. Check which signal the loop depends on.

**Cause 1: it waits for `agent.thread_message_received` from the run.** A run never sends that event at its end. After `workflow_run.status_ended`, the server hands the agent an *ending notice*, which is not an event on any stream, and the agent takes a turn on it. Watch for `workflow_run.status_ended`, then follow the events of the agent's turn, which do appear.

**Cause 2: it waits for an event carrying each thread's result.** No event records a run thread's result to the workflow. The sign that a thread is done is `session.thread_status_terminated` on the primary stream, and even that leaves open whether a result came back.

**Cause 3 (early exit): it counts `idle` threads as finished.** A run thread with status `idle` can continue later. Count only terminated threads.

**Cause 4: the session was archived.** Every phase that starts also ends, and a phase still open when the run ends receives its `workflow_run.phase_ended` before the run's `workflow_run.status_ended`. After the session is archived, neither event arrives on the stream, so a loop reading only the stream sees an open phase and an open run indefinitely. List the session's events to read both. A run ended by archiving also gets no ending notice and no agent turn; `session.status_terminated` follows instead, so treat that event as the cue to stop streaming and read the event list.